# How a Claude Code self-hosted runner keeps a session's token current

In a self-hosted environment (public beta, Team and Enterprise plans), Claude Code cloud sessions run on runners that an organization deploys in its own network. Each session holds `CLAUDE_CODE_OAUTH_TOKEN`, a short-lived token that the runner rotates by sending replacements over the session's stdin.

A turn that ends with a 401 or 403 from the Anthropic API prompts the runner to fetch a fresh token and pass it to the session. The failed turn is not retried. Should the fetch itself fail, the log gets an `inference_token refresh failed` line stating when the next attempt comes, and attempts continue for as long as the session runs. Before v2.1.274, the runner gave up after a few attempts, a failed turn triggered no fetch, and turns failed with 401 until the next scheduled fetch.

Delivery over stdin produces a recognizable failure. When every call begins failing about 30 minutes into a session, a wrapper script has likely severed stdin. `WARNING:` lines containing `NOT delivered` or `reports that its stdin has closed` reveal this, provided that both runner and session use Claude Code v2.1.352 or later.

Refused renewal is a separate case. The message `The server has refused to renew this session's access to the model` means the token expired and the runner's requests for a new one received HTTP 400. The runner logs `the server has refused to renew the inference_token` and keeps asking while turns fail. Success brings `The server renewed this session's access to the model`. Otherwise the process eventually exits with a failure such as `The session process exited with code 1`.

A new session avoids the wait. If it also fails, check whether your proxy or gateway sent the 400. If none did, give your Anthropic account team the first session's ID.